Olu's team asked for a chat window where they can type questions such as "What open pull requests are there across all my repositories?" and get an answer from Claude. He plans to build the GitHub connection by hand and is trying to estimate the work.

Built by hand, the chat interface needs a tool for every GitHub operation Olu wants to support. A tool is a function that Claude can call, and each one has two parts that he must write: a schema and a function. Listing repositories needs something like `get_repos`, searching issues needs something like `search_issues`, and every further operation adds another pair to his server.

This is the cost of working without the Model Context Protocol (MCP). With MCP, a communication layer that gives Claude context and tools, Olu would connect to a GitHub MCP Server that already implements such tools.